**First request saves, later requests reuse**

When an application sends Claude the prompt "Please summarize this" for the first time, Claude processes it and saves the computational results. When the same prompt shows up again inside a follow-up request, Claude can check for those saved results and pick them up, with no need to begin again from nothing. The first action is a write to the cache and the second is a read from it. This write-then-read pattern is how prompt caching operates for Claude with Amazon Bedrock.